**`server.config.files.store` on Kubernetes**

`server.config.files.store`, in the server values file, names the file store that turns on the Files API (preview) for self-hosted Claude Managed Agents. Add 1 GiB of memory in the same edit. This Azure Blob Storage example starts from the chart's default memory:

```yaml
server:
  resources:
    requests: {memory: 2560Mi}
    limits: {memory: 7Gi}
  config:
    files:
      store:
        backend: azure
        azure: {account: acmecmafiles, container: files}
```

For Amazon S3, `store` becomes `{backend: s3, s3: {bucket: <bucket>, region: <region>}}`. For Google Cloud Storage, it becomes `{backend: gcs, gcs: {bucket: <bucket>}}`.